A trader has sketched how far a stock might jump or fall on results day but has no way to tell whether her guesses are reasonable. The `earnings-preview` skill from Anthropic's anthropics/financial-services repository points Claude to two checks.

The first looks backward. The skill says that historical earnings reactions help calibrate expectations, and it suggests a search of the form "[company] earnings reaction history", with the company's name filled in.

The second looks at current pricing. According to the skill, the options-implied move tells you what the market expects, and it should be compared with your own scenarios, which in this workflow are the bull, base and bear cases. Both checks feed the one-page preview: past moves supply historical context for each scenario, and the implied move from options appears in the trading setup beside recent stock performance.